An administrator at a teaching hospital has read about a hackathon-built patient simulator and asks whether any institution actually plans to try it. For Medkit, Bedirhan Keskin's gamified clinic for medical residents and junior doctors, Anthropic reported early interest in its June 15, 2026 article on the winners of the Built with Opus 4.7 Claude Code hackathon, where Medkit took first place.

The article said Medkit was already gaining traction: three medical faculties and a pharma company, all based in Istanbul, were set to start running pilots in the coming weeks. The timing matters for the administrator's question. As of that date the pilots were planned and had not yet started, so the report shows four organizations lined up to test the tool and gives no pilot results.